**Q: Auto-resume failure modes: what do I see if the follow-up request errors, or if resuming isn't possible?**

These two cases look different with `betaAutoResumeMiddleware` in the Anthropic TypeScript SDK, the beta middleware that continues turns stopped by `max_tokens`, the server timeout or `pause_turn`.

If a request that resumes the turn fails, your call throws that request's error, so handle it where you make the call.

A turn may also be impossible to resume, for example because `max_tokens` is too small. Then a block that was cut off is placed in the message's `incomplete_content` field and not in `content`. Code that reads only `content` won't see that partial block.